**Q: New to the Claude API tool runner. If a web search pauses partway through, do I have to restart it myself?**

On recent Python and TypeScript releases you don't. The tool runner (beta) is the SDK helper that drives the tool-use loop for you. Starting with `anthropic` 1.1.0 for Python and `@anthropic-ai/sdk` 0.121.0 for TypeScript, it resumes a response with `stop_reason: "pause_turn"` by itself. That stop reason means the server-side loop for tools such as web search reached its iteration limit. Each resume counts toward `max_iterations`, the runner's iteration cap, so allow for pauses when you choose that value. Check your installed version first, because earlier releases end the runner on a paused turn.